One company runs two features on the Claude API: a voice concierge for hotel guests and a back-office job that drafts long weekly occupancy reports. An engineer plans to shorten both prompts and expects both features to get faster.

The outcome depends on which wait matters. For the concierge, guests feel the silence before the first token, and uncached input tokens add to that time to first token (TTFT) on every call. Trimming its prompt is a latency lever.

For the report, what counts is when the whole task finishes. Most of that time usually goes to writing output, so a shorter prompt mostly saves cost. The engineer should present the report trim as a saving and look to output tokens, another loop and output change, for speed. Both trims change what the model sees, so both are checked on an eval.